Version 4.23118.0 is the minimum that both the old and the new device must run for a full export and import in Claude Desktop on third-party (3P). If either one is older, only sessions, their output files and project names make the move, so updating comes first. Version 18.19841.0 is a second threshold: designs and slide decks move only when both devices are at that version or later. The two devices must also share an operating system and an organization for the export to be used.